**`tool_result` events for web searches**

In Claude Desktop on third-party (3P), each search the model runs produces a `tool_result` event in the task or Code session telemetry sent to your OTLP collector, whichever search option is in use. Provider-side and gateway-side searches appear as a `WebSearch` event; searches through the built-in server or a remote search server appear as an MCP tool event. Adding `toolDetails` to `otlpContentCapture` includes the tool input, which holds the query text, with long values truncated.